Adding a field to the response schema halfway through a cached conversation has a side effect on the Claude API: any prompt cache for that thread is invalidated. The edit alters the format that JSON outputs (part of structured outputs) enforce, and a change of format is what triggers the loss. Designing one schema that serves every turn of the thread avoids it, because the value of `output_config.format` then stays the same.